A garden-center chain keeps a separate Google Cloud project for each business unit, and the plant-care chat agents should be charged to the retail unit. Its self-hosted Claude Managed Agents server can call Claude Models on Google Cloud (Google managed) with this settings block:

```yaml
inference:
  provider: vertex
  region: us-east5
  project_id: my-project
```

`project_id` is the project that the calls are made in and billed to, so the developer replaces `my-project` with the retail unit's project. `region` cannot be left out. It takes either a location of Google Cloud's Agent Platform that offers the models the agents use, such as `us-east5` in the block above, or the value `global`.